Turning fast mode on in Claude Code is done with a command in the terminal. When Anthropic's changelog announced fast mode on Google Cloud on November 10, 2026, the entry pictured a terminal session on Claude Fable 5.2 via Google Vertex AI in which fast mode was switched on. The command shown in that session was `/fast`:

```
/fast
```